# Worked Example: Mechanical Edits to an Async Module for the `anthropic` Python SDK 1.x

Suppose an async service written for 0.x of the `anthropic` Python SDK inspects raw HTTP responses from the Claude API, references several older names and requests output in a format described by a dict. Most of its upgrade to 1.x is substitution.

**Raw responses first.** Below, `raw` holds the result of an async `.with_raw_response` call.

```python
# 0.x
message = raw.parse()
body_text = raw.text
body_bytes = raw.content

# 1.x
message = await raw.parse()
body_text = await raw.text()
body_bytes = await raw.read()
```

Two changes overlap here. The attributes `.text` and `.content` turn into the calls `.text()` and `.read()` for every raw response, and async code additionally awaits them, as it does `parse()` and `json()`. If a function was annotated with `LegacyAPIResponse`, that annotation is replaced too.

**Then the remaining substitutions.**

| 0.x | 1.x |
|---|---|
| `BetaBase64PDFBlockParam` | `BetaRequestDocumentBlockParam` |
| `READ_MAX_BYTES` | `DEFAULT_MAX_FILE_BYTES` |
| `Transport`, `AsyncTransport`, `ProxiesTypes` | names from `httpx2`, the SDK's HTTP library in 1.x |
| `parse(stream=)` | `messages.stream()` |
| `body=` with bytes | `content=` |
| `output_format={...}` | `output_config={"format": ...}` |

The last row applies to raw dicts, wherever they appear, helper methods included. A helper given a model class through `output_format=Model` keeps that form.

One item needs reading rather than search and replace: a branch that tests `isinstance` against `Stream` must be retargeted for 1.x.

**Finally, check the result.** Run `python -m compileall -q` over the edited code, then the project's type checker if one is configured, since nearly every missed call site is a type error on 1.x.